**The contract-review skill's DocuSign fallback**

The contract-review skill in Anthropic's Small Business plugin has a fallback for two situations: DocuSign is not connected, or the envelope is not found. In either case, its reference file `docusign-fetch.md` tells Claude to give this message:

```
"DocuSign isn't connected — paste the contract text or attach the file directly."
```

The message offers the user two other ways to supply the contract, by pasting its text or by attaching the file.